# Weighing the side effects: questions to answer while containing a self-hosted Claude Managed Agents sandbox

Several actions in the manual stop procedure cost data or disturb other sessions. These are the choices an administrator faces.

**Should I copy the files first?** Stopping the sandbox of an ended session can delete its files, and on Kubernetes `/workspace` can go along with a `Terminating` pod. Copying preserves them, but the sandbox's code runs in the meantime. Memory edits that the worker has not uploaded are lost either way.

**Will a `Terminating` pod end without me?** On Kubernetes, the dispatcher that starts sandboxes removes a session's sandbox minutes after the session ends, which is why a sandbox lookup can come back empty. The pod's code can run up to 6 minutes on a `Ready` node. A second delete is not always faster, and `--force` only hides the pod.

**Which pod is mine?** List the candidates, then read each `Terminating` pod's log:

```bash
kubectl -n cma get pods -l anthropic.com/role=sandbox -o wide
kubectl -n cma logs <pod> -c fetch | grep "assigned session"
```

Insert `--previous` after `fetch` when the log search is empty. If an ID never appears, handle the pod as belonging to your session.

**Should I power off the node?** Consider it when the pod stays `Terminating` after you have killed its processes. The code may still be alive, and no time limit applies on a node that isn't `Ready`. Powering off stops it and also ends the other pods there, whose commands can run again, and every session on the node waits for its repair or deletion. If waiting is not an option, cut the power first and delete the node second.

**Should I restart the servers?** Event streams opened by a leaked key or worker token can persist until a restart, yet a server without a database is erased by one. A stream opened with a single sign-on token closes a minute after that token expires.